# Anatomy of a usage row in the Claude for Government Analytics API

The Analytics API is a read-only HTTP API, in beta and off by default, that reports a Claude for Government organization's token usage and estimated cost. Every row from its `/usage` path describes one period, bounded by `starting_at` and `ending_at` in UTC, and one combination of the fields requested with `group_by[]`.

The `group` object shows that combination. A field in it is `null` either because the request did not group by it or because the usage has no value for it. With `group_by[]=actor`, `group.actor` identifies the member. Its `deleted` flag turns `true` when the member is deactivated or moves to another organization. A move also sets `name` and `email_address` to `null`, while `user_id` remains.

The `usage` object holds the counts:

```json
"usage": {
  "uncached_input_tokens": 297877,
  "cache_creation": {
    "ephemeral_1h_input_tokens": 0,
    "ephemeral_5m_input_tokens": 458327
  },
  "cache_read_input_tokens": 5718706,
  "output_tokens": 166493,
  "total_tokens": 6641403,
  "server_tool_use": {
    "web_search_requests": 0
  },
  "requests": 124
}
```

Input comes in three kinds, sorted by how it relates to the prompt cache. `uncached_input_tokens` is input that was neither read from the cache nor written to it. `cache_creation` is input written to the cache, divided into 5-minute and 1-hour writes. `cache_read_input_tokens` is input read from the cache. Tokens that Claude generated appear in `output_tokens`.

`total_tokens` combines input and output, with cached input included. In the row above, 297,877 + 458,327 + 5,718,706 + 166,493 equals 6,641,403.

Two fields are easy to misread. `requests` is a count of requests that reached Claude, so canceled requests and requests that ended in an error are part of it. `web_search_requests`, under `server_tool_use`, is `0`.